**Q: What are the bracketed tags in a `reg-feed-watcher` digest, and can I have them removed for a cleaner look?**

They are source tags. The skill, from the regulatory-legal plugin in anthropics/claude-for-legal, tells Claude to mark every citation and regulatory item with its origin:

- `[Federal Register]`, `[<regulator> RSS]`, `[CourtListener]` or the specific MCP tool name for retrieved items
- `[web search — verify]` for web search results
- `[model knowledge — verify]` for items from the model's training data
- `[user provided]` for manually pasted items

According to the skill, items tagged `verify` carry higher fabrication risk than tool-retrieved items and should be checked first. On removal, its instruction is never to strip or collapse the tags, since they are your fastest signal about which citations to verify.